A volunteer who maintains a community theater's box office server has one machine, a few containers and a token from the organization's Owner. The stored signing keys were just removed, and new ones must be generated.

On Docker Compose, a Claude Enterprise MCP tunnel gets its new certificate authority (CA) from the setup component. From the deployment directory, the volunteer runs this and pastes the setup token at the prompt:

```bash
(
  printf 'Setup token: '; read -rs API_TOKEN; echo
  export API_TOKEN
  docker compose run --rm -T -e API_TOKEN setup </dev/null
)
```

Setup writes its CA and the proxy's server certificate to `data/`. It also keeps any CA that it finds there, which is why a replacement deletes `data/ca.crt` and `data/ca.key` first. A good run's log ends with `init completed successfully`. This procedure fits only installs that supplied no certificate, where the `setup` service uses `--register-ca`.